Dumping the conversation array of a genealogy app's maintenance agent reveals dozens of identical system reminders. The engineer assumes each one is billed on every request and starts sketching a pruning routine.

No pruning is needed. The reminders were sent to Claude Fable 5.1 as turn-scoped system messages, a Claude API beta enabled by the header `mid-conversation-system-clear-at-2026-08-21`:

```python
{"role": "system", "content": "...", "clear_at": "next_user_message"}
```

The API clears such a message once a later user message exists. A cleared message still sits in the `messages` array, which is why the dump shows it, but the model doesn't see it and it costs no input tokens.

Old copies should be left in place and unchanged. Deleting or rewriting them would be an edit to earlier turns, and that invalidates the thinking blocks that came after them.